A tool-rental shop's developer gave his proxy a self-signed certificate as a shortcut while linking Claude to private availability tools. MCP tunnels (a research preview on Claude Platform for calling a private MCP server) use something else: the proxy's certificate is signed by a CA he controls.

The quickstart issues it in two OpenSSL steps. The first makes an RSA 2048 key and a signing request (CSR) whose CN is the tunnel domain. The second signs that request with the CA. On macOS or Linux:

```bash
openssl req -newkey rsa:2048 -nodes \
  -keyout data/tls.key -out /tmp/server.csr \
  -subj "/CN=${TUNNEL_DOMAIN}"
openssl x509 -req -in /tmp/server.csr \
  -CA data/ca.crt -CAkey data/ca.key -CAcreateserial \
  -out data/tls.crt -days 90 -extfile data/tls.ext
```

The CA files and the extension file `data/tls.ext` must already exist. The lifetimes differ sharply: 90 days for this server certificate, 3650 days for the CA.